An evaluation that compares versions 4.6, 4.7, 4.8, 5, 5.5 and 5.6 within a single Claude family can plan around one pair of limits, because all six have 1M context and 128K max output. Only Opus spans that many Active versions, which makes it the largest current family. From the lowest number up, the Claude API aliases are `claude-opus-4-6`, `claude-opus-4-7`, `claude-opus-4-8`, `claude-opus-5`, `claude-opus-5-5` and `claude-opus-5-6`.